**How little access a cluster binder design run needs**

None of the GPU steps in a binder design run requires a secret, so none is mounted into any job. The same restraint covers the rest of the access: pods get no service-account token, nodes are off limits, and the Kubernetes identity that Claude Code works under reaches only a single namespace. These four points make up the "Least privilege" item among the security and data handling notes of the cluster guide for Binder Gauntlet, found in the anthropics/life-sciences repository.